At the morning meeting, a plant manager wants to see the machine that is still broken, with an honest sense of what is known about why. In Anthropic's claude-for-manufacturing plugin, the downtime record contract's worked example spells out how the `daily-production-report` skill must read such a record, one from `breakdown-diagnosis` where `ended_at` is null and the diagnosis is advisory. The report appends it as a `downtime_events` row. It leads the exceptions section with it, because the machine is still down. It prices the stoppage as "unpriced so far" rather than zero minutes. And it gives the leading cause together with its confidence (medium, in the example) and its `advisory` state, not as the established reason, since no technician has confirmed it yet.